An audiobook studio wants Claude to draft long narration scripts through its Rust service. The developer plans to allow up to 64,000 tokens per script and is unsure where that ceiling goes and whether the existing single-response call can stay.

In the Claude API Rust SDK, the output limit is set on the request params with `max_tokens`, and the result is rebound to `params`. The size of the value affects which method to call. With the default timeout, `create()` fails before sending when `max_tokens` is above 21,333. A limit of 64,000 is over that line, so the service switches to the streaming method, `create_stream()`:

```rust
let params = params.max_tokens(64000);
let mut stream = client.messages().create_stream(params).accumulate().await?;
let message = stream.final_message().await?;
```

The `accumulate()` call before `.await` has the stream assemble the script, which `final_message()` then returns as one complete message.